A chatbot, legal services, financial services and coding are the four use cases through which Anthropic's Prompt Engineering Interactive Tutorial (GitHub repository anthropics/courses) teaches complex prompts for Claude. Financial services and coding are the two marked as exercises. The chatbot part covers complex prompts from scratch, and legal services has a part of its own. All four belong to Chapter 9, titled Building Complex Prompts (Industry Use Cases).